**Q: Under Enterprise Frontier Safeguards, who ends up holding request and response data, who can open it, and does a settings change clear it?**

Once your organization has access to Enterprise Frontier Safeguards (EFS, in beta), workspaces configured to retain data may keep copies of your API requests and responses. Those copies sit in Anthropic-managed storage or in your own bucket, depending on the workspace's configuration.

Your team can read a copy in just two situations: you connect **Safety Case and Transcript storage**, or Anthropic flags the copy for your review. A settings change doesn't clear anything. Reconfiguring the workspace or the organization later leaves copies that were already kept in place.